**New proxy never logged `mcp-proxy listening`. Claude Enterprise MCP tunnel, no-gap Docker Compose method. What do I do with the half-started project?**

Remove it before another attempt:

```bash
docker compose -p "${NEW:?}" down
```

`NEW` is the shell variable that holds the second project's name, so run this in the same shell and deployment directory as the earlier steps. The same cleanup covers all three checks in the procedure: the proxy not listening, the new tunnel client missing `relay authenticated` or logging `at capacity`, and a failed tool-call test.

Deal with the edit straight away too. Undo it or correct it, because the first project reads the same files when it restarts.